The founder of a travel-planning service lists three needs: returning customers should not have to repeat their tastes, the work should be split among focused helpers, and drafts should be checked and improved before delivery. Claude Managed Agents has a guided tutorial for each.

CMA_remember_user_preferences teaches memory stores across sessions, used to learn and recall customer preferences. CMA_coordinate_specialist_team builds a multiagent coordinator with three scoped specialists. CMA_verify_with_outcome_grader teaches Outcomes, the grade-and-revise loop. That last one has a special place in the launch-your-agent skill, whose example bank calls the loop "our default kickoff pattern." A founder who runs the skill therefore meets Outcomes by default, and this tutorial is where the pattern is taught end to end.